An engineering director at a game studio is preparing to roll out an AI coding assistant to sixty developers and has written four questions on a whiteboard. Can people sign in with their work accounts? Can rules be set once for everyone? Can access differ by role? Can spending be traced to individuals?

For Claude Code deployments, the Claude apps gateway has a feature matching each question. Corporate SSO (single sign-on) login covers the work accounts. Centrally enforced policy covers rules set in one place. Role-based access covers differences between roles, and per-user cost attribution shows what each person spent. The studio gets these four capabilities by self-hosting the gateway, which serves as a control plane for Claude Code running on Amazon Bedrock, Google Cloud, or Microsoft Foundry.